**Can I close the ticket for our Claude Enterprise MCP tunnel? The rollout finished, the pods are Ready, and the client log looks clean.**

Not yet. Ready gateway pods and a `relay authenticated` line in the `tunnel-client` log tell you that the Kubernetes deployment is running and that Anthropic accepted the connect token. They leave two things untested: the tunnel domain and the certificate. An end-to-end tool call is the only proof that both are correct.

Before closing, have an Owner add one of your MCP servers as a custom connector in claude.ai. A member of your organization then clicks **Connect**, signs in, and asks Claude to use one of the connector's tools. The tunnel works when the `mcp-proxy` log shows `request completed` for that call with status `200` or `202`.